Regional theaters submit season proposals to a touring agency, whose Claude API tool assesses ticket forecasts and venue risks. Some proposals omit budgets altogether, and the tool comments on them anyway. The prompt already says "tell me if you're unsure", which names only one of the ways an answer can lack support.

An uncertainty instruction can list two triggers: Claude being unsure about some aspect, and the material itself missing necessary information. A prompt for analyzing a merger and acquisition report handles both in one sentence:

```text
If you're unsure about any aspect or if the report lacks necessary information, say "I don't have enough information to confidently assess this."
```

The agency can reuse that line, swapping "report" for "proposal". Allowing Claude to admit uncertainty can drastically reduce false information, though it does not eliminate it, so booking decisions still call for validated figures.